**Q: Isn't Claude Mythos 5.2 a separate, bigger model than Claude Fable 5.2? The different name made me think so.**

It isn't. Anthropic states that Claude Mythos 5.2 is the same model as Claude Fable 5.2. What distinguishes it is the audience: Claude Mythos 5.2 is for cyber and life sciences organizations that are in Anthropic's Cyber and Life Sciences Verification Programs. The two were announced together in one claude.com changelog entry, which also noted that Claude Security now scans with Claude Mythos 5.2.